`user.message` doesn't require an idle session in Claude Managed Agents when the session has async tools (beta, header `managed-agents-2026-04-01`). The client can send the event while tool calls are still open. The API also accepts it when the session is at `requires_action`. Acceptance isn't unconditional, because a few cases remain in which the API rejects a message.